**Creating and modifying PDFs from JavaScript**

Building a new PDF or changing an existing one in JavaScript calls for a library written for that language, and the pdf skill reference (`REFERENCE.md`) in the research agent of Anthropic's claude-agent-sdk-demos repository names one. The reference calls it powerful and says it creates and modifies PDF documents in any JavaScript environment. It is MIT-licensed, and code imports its `PDFDocument` class. The library is pdf-lib:

```javascript
import { PDFDocument } from 'pdf-lib';
```